The Messages API's top-level `system` field serves two purposes. First, it is where Claude system instructions normally go when they are known at the outset: it sits ahead of every message, belongs to the stable prefix, and lets later turns hit the prompt cache. Second, it is the fallback for models that don't support mid-conversation system messages (`role: "system"` entries appended to `messages`) when migrating to a supported model isn't possible. Editing it partway through a session has a cost, since the cache is invalidated for everything that follows.